**Why a Jira upload should not pass an original file name to curl**

In a form upload, curl treats a `,`, `;` or `"` inside a file name as additional files and options. A name chosen by someone else is therefore unsafe in `file=@NAME` or in `filename=`. The safer pattern pipes the bytes through stdin with `file=@-`, labels them with a simple self-typed name, and sets `type`, falling back to `application/octet-stream`. The path is captured in `$f` using `find DIR -type f`, a command that skips symlinks, and supplied as `< "$f"`. This guidance comes from the jira-api skill's reference in Anthropic's claude-tag-plugins.

```bash
curl -F "file=@-;filename=screenshot.png;type=image/png" -H "X-Atlassian-Token: no-check" URL < path.png
```